**I assume that to get anything out of the Anthropic Economic Index through Claude, I still have to download the data and write a script to analyze it. Right?**

No, neither step is needed. The Anthropic Economic Index connector, found in claude.ai, gets you to the index's data through plain-language questions. You ask Claude something like which occupations use AI the most, and the connector reaches the data for you, with no dataset to download and no analysis code to write. The index itself measures how AI is actually being used in the economy. For anyone who does want the full data in hand, Anthropic keeps the complete datasets freely available on its website.